**Claude API block types for text, images and PDFs?**

*Which `type` value goes with which kind of file? And which image formats work?*

When a Claude API message's `content` is a list of content blocks, each block has a `type` field that tells the API what the block contains. These three values cover text, images and PDFs:

| To send | Set `type` to | The block is called |
|---|---|---|
| Text | `"text"` | a text block |
| An image (JPEG, PNG, GIF or WebP) | `"image"` | an image block |
| A PDF | `"document"` | a document block |

A PNG screenshot therefore goes in an image block, a PDF report goes in a document block, and your question about either one goes in a text block. Note that the value for a PDF is `"document"`. Image and document blocks also need a `source` field that says where the file comes from.